Yuki is wrapping a reporting system for AI use and has named her functions the way they appear in the menu: "Export Data, v2" and "List Admin Tools". A reviewer flags the names, and she wants to know the rules.

The Model Context Protocol (MCP), specification version 2026-07-28, sets these SHOULD-level conventions for a tool's `name`. Length runs from 1 to 128 characters, inclusive. Case matters, so `getUser` and `getuser` count as different names. The allowed characters are ASCII letters (A-Z, a-z), digits (0-9), underscore, hyphen and dot. Spaces, commas and other special characters should not appear.

Valid examples include `getUser`, `DATA_EXPORT_v2` and `admin.tools.list`. Yuki renames her two tools `DATA_EXPORT_v2` and `admin.tools.list`, and moves the menu wording into the optional `title` field, which holds a human-readable display name.